A front-end developer added a calling widget to his company's sales tool. Some reps get stuck on a login screen forever, and others see the widget but can't place a call. He wonders whether his setup is unusually broken.

These are familiar complaints about Zoom Phone Smart Embed, one of the integration surfaces for Zoom Phone, according to the phone reference in the Zoom plugin for Claude (partner-built, in the anthropics/knowledge-work-plugins repository). Drawing on recent Developer Forum questions, it lists three common problems. Smart Embed shows a login that never completes. The widget loads, but outbound or inbound calling does not work. The `zp-make-call` and search-and-match behaviors are inconsistent. The developer's two symptoms match the first and second items, and the reference's answer pattern for them begins with confirming that the approved Smart Embed domain matches the real runtime origin exactly.